**Settle the refresh token question before customers link**

Whether your back end needs a refresh token depends on how it bills, and the timing of that decision has a consequence in Linked billing, a Claude Platform OAuth beta feature. Asking for the token after a customer is linked creates a new connection in place of the old one. Without a refresh token, request the scope `billing:attribution`. With one, turn on **Offline access** for the app and request `billing:attribution offline_access`.